A middle-school science teacher hands out a chart with several places to write. His old directions sent students to a spot by its location on the page, and half the class asked which spot he meant.

When Claude follows the `k12-lesson-differentiation` skill from Anthropic's `anthropics/k12-teacher-skills` GitHub repository, it is told to write such directions differently. The skill turns an existing lesson into below, at and above proficiency-level versions, and the accessibility rule in its output contract keeps meaning out of position alone. Claude is to point students to a named element such as "the Evidence column," never to "the box on the right."

The wider principle is that the pages get photocopied, so meaning has to live in the words and not solely in color, position or decoration. On the teacher's chart, each direction would refer to a column by its name.